**Reducing leaked-key risk for Claude's BigQuery service account**

A leaked key for Claude's service account passes a VPC Service Controls perimeter from any source after the ingress rule admitting that account has been added. Two actions limit the risk: once the connection is working, the admin removes the key file that Google Cloud saved to their machine, and they avoid making additional keys for the account. Both belong to setting up the Claude Tag BigQuery connector for a project inside a perimeter.